**Briefing: first calls against a Confluence Cloud site**

*Scope.* This briefing covers connection setup and basic lookups as documented in the confluence-api skill of Anthropic's claude-tag-plugins repository.

*Base URL.* Requests go to `${CONFLUENCE_BASE}`, which is the site's `/wiki` root, for example `https://your-domain.atlassian.net/wiki`. The prefix is mandatory: without `/wiki`, every call returns 404. Anyone who also works with Jira on that site should keep the two bases apart, since Jira answers at the root (`/rest/api/3/...`) with no `/wiki` segment.

*Sanity check.* `GET /rest/api/user/current` returns the authenticated user, and the skill's reference recommends it as a sanity check.

```
GET ${CONFLUENCE_BASE}/rest/api/user/current
Authorization: Basic <base64(email:api_token)>
Accept: application/json
```

The path is a v1 path. The reference states that v2 has no user endpoints yet, so v1 handles users and groups.

*Other user lookups.* Three further v1 calls take an `accountId` parameter:

- `GET /rest/api/user` fetches a single user.
- `GET /rest/api/user/bulk` fetches multiple users, with the IDs separated by commas.
- `GET /rest/api/user/memberof` returns the groups that the user belongs to.

*Space identifiers.* Moving on to v2 calls means changing how spaces are named. The v1 API used string keys such as `ENG`. In v2, space IDs, page IDs and comment IDs are numeric strings, and a key does not stand in for them. The numeric ID for a known key is found via `?keys=ENG`.